**Database or your own store for new credentials**

A self-hosted Claude Managed Agents server has its own database, but the secrets of vault credentials don't have to live there. You can have them stored in a system that you already operate, and this applies to new vault credentials. Only a self-hosted server provides the choice, through its optional secret manager feature.